Suppose a developer wants Claude to analyze a dataset with the code execution tool and then wants to retrieve the chart that the tool produces. Both getting the dataset in and getting the chart out are jobs for the Claude Files API. Providing datasets or documents as inputs and downloading generated outputs is a pairing for which that API is especially well suited.